The exact limits on naming an MCP server appear in the 400 error that Claude Sonnet 5.6 returns when it refuses a name. A request that lists the servers in question therefore works as a test. Expect a refusal for an empty name, an overly long one, or one with an unsupported character, as with the colon in `localhost:8080`. No change is needed for short names like `example-mcp` that use only ASCII letters, digits, hyphens and underscores. These checks are part of using the MCP connector with this model.